Mechanics using a car-diagnostics assistant on `claude-sonnet-5-6` lose a half-finished session whenever the Claude API answers that a thinking block "is bound to a different conversation." The developer wants automatic recovery that doesn't hide the underlying bug.

This preserved thinking error means content before a thinking block changed. Send the beta header `anthropic-beta: thinking-binding-controls-2026-08-01` and `thinking.block_binding.prefix_mismatch_behavior` set to `"error"` on every request, so a failure is a 400 on every model. When one arrives, switch only that conversation to this setting:

```json
{
  "thinking": {
    "type": "adaptive",
    "block_binding": {
      "prefix_mismatch_behavior": "drop_block"
    }
  }
}
```

Use it on every later request, and store the choice with the conversation, because the API doesn't keep it between requests. Send again once, and log the error. If the same error returns, the setting didn't reach the API.